Someone with a personal Claude account who wants a copy of their chat history and account information does not need a paid subscription to get it. Free users qualify, as do individual subscribers on Pro, Max, and Ultra. The feature that produces this copy is the Claude data export, which is started from Settings > Privacy on the web app or Claude Desktop and delivered as an emailed download link.